A developer at a real estate firm has built a due-diligence assistant that reviews a property's title history, zoning rules and inspection reports. One agent does all of it in sequence. The job is slow, and zoning details end up mixed into the inspection summary because everything shares one conversation.

Multiagent orchestration in Claude Managed Agents, a beta feature, fits this problem. It lets one agent coordinate with other agents inside a single session to finish complex work. The agents can act in parallel, and each has its own isolated context, so the agent reading inspection reports does not carry the zoning material. Isolated, parallel work helps improve output quality and can also shorten the time to completion. The developer enables coordination in the `multiagent` block of the agent's definition, for example with `"type": "multiagent_20261001"`, a type that Amazon Bedrock does not offer.